**How to run model mapping in the portfolio-rebalance-review skill**

The portfolio-rebalance-review skill belongs to Claude for Financial Advisors, Anthropic's plugin of advisor workflows for Claude Cowork. Its Step 3, Model-Portfolio Mapping, lines a household's holdings up against a model portfolio. The instructions lead Claude through four moves.

1. **Find out whether BlackRock Advisor Center is available.** Claude looks in its tool list or runs a `ToolSearch` on the platform's name. It never guesses an `mcp__blackrock__*` prefix. `ListConnectors` serves only to explain a gap, and the field to read is `enabledInChat`, not `connected`.

2. **Get the model.** With Advisor Center connected, the model lineup and the chosen model's holdings come from it. Without it, Claude works from a model definition that the advisor supplies. If there is no definition either, Claude says so and skips the mapping, because scoring against an assumed model is ruled out.

3. **Confirm that the target has holdings.** According to the skill, a holdings read on a model outside the firm's entitlement returns empty instead of failing. It shows no holdings, a zero weight total, and metadata that looks like any other model's. Scoring against that silent zero target would produce drift figures that are all wrong in the same direction, so Claude checks before it scores.

4. **Write the mapping table.** Each row runs current holding → model position → fit, and the fit is one of three values: matched, close substitute or orphan. An orphan is a holding with no counterpart in the model. Its model-position cell reads "— none in model", and Claude never fills that cell with a substitute of its own choosing.